**Undoing a rejected MCP server in Claude Code**

You may have declined a project's `.mcp.json` server when Claude Code asked, then decided you want it. Such an MCP (Model Context Protocol) server shows as `Rejected (see disabledMcpjsonServers in settings)`, the status used whenever a `disabledMcpjsonServers` entry rejects a server. Recovery takes two commands in the project folder, and you approve the server once the second one prompts you:

```bash
claude mcp reset-project-choices
claude
```

Note that `claude mcp reset-project-choices` clears your earlier approvals of the project's servers along with the rejections.